# Personal benchmarks for Claude

New AI models come out often, and the public scores that accompany them say little about any one person's work. For this reason, the Claude Academy course "AI Fluency for Scientists (beta)" recommends a personal benchmark: a small set of test items drawn from the tasks that you care about. Such a benchmark is a repeatable measurement. When a new model appears, you run it and can tell within minutes whether the model is better at your work.

## The parts of an item

Every item consists of two parts. The *input* is the actual material that Claude works on, written out in full. A paragraph from a draft is one example. The second part is *what good looks like*, meaning the passing criteria against which an answer is graded.

## Why the input stays fixed

An input must be exactly the same on every run. If the text changes between runs, the results can't be compared, and a difference in outcome can't be credited to the model.

## Why difficult items belong in the set

A good personal benchmark comes from your own work, stays small and contains items that Claude can't do yet. An item that already passes has no room to show improvement, whereas an item that fails today will reveal progress when it begins to pass. The course uses five items, and its drafting prompt asks Claude to make at least two of them hard enough that Claude would probably fail them today.